The cache read multiplier for Claude Opus 5.6 is 0.05, applied to the model's base input rate of $4 per million tokens. Other models can have other multipliers. At this one, 40,000 cache read tokens cost $0.008 USD. In a 1-hour Claude Managed Agents session with 50,000 input and 15,000 output tokens, reading those 40,000 from cache yields $0.04 uncached input + $0.008 + $0.30 output + $0.08 runtime, a total of $0.428 rather than $0.58.